The Greenhouse MCP server, the official connector between Claude and a Greenhouse recruiting workspace, has a group of capabilities for candidates and prospects. According to its Claude marketplace listing, Claude can use it to search and update candidates, track their education and employment history, manage tags and attachments, add notes, merge duplicates, and work with prospect pools.